Oskar launches Claude Code sessions through his own wrapper program, passed to the self-hosted runner with `--exec-path`. The wrapper installs trust in the listener certificate of his self-hosted Agent Proxy. The runner process lacks that trust, so its own test of reaching the proxy can't succeed.

His case is what `SELF_HOSTED_RUNNER_SKIP_AGENT_PROXY_CHECK` exists for:

```bash
export SELF_HOSTED_RUNNER_SKIP_AGENT_PROXY_CHECK=1
```

The runner then starts sessions without checking that it can reach the proxy. It also registers directly, so it needs direct access to the Anthropic API. Set the variable only when the `--exec-path` program gives sessions a route to the proxy, or trust in its listener certificate, that the runner doesn't have. The proxy stays necessary: sessions still need it, as do HTTPS clones without `--use-anthropic-git-proxy`. Self-hosted environments are in public beta on Team and Enterprise plans.